`managedMcpServers` is the Claude Desktop configuration setting that holds the BigQuery MCP server entry when an organization on third-party inference manages configuration through MDM (mobile device management) or a bootstrap server rather than the Enterprise Admin Console. The entry gives the server's name, transport, URL, and the credentials of the Google Desktop-app OAuth client:

```json
{
  "name": "BigQuery",
  "transport": "http",
  "url": "https://bigquery.googleapis.com/mcp",
  "oauth": {
    "clientId": "CLIENT_ID.apps.googleusercontent.com",
    "clientSecret": "GOCSPX-YOUR_CLIENT_SECRET",
    "authorizationServer": ["https://accounts.google.com"]
  }
}
```